A cost spreadsheet that covers both Claude Fable 5 and Claude Opus 5.6 cannot reuse one caching percentage for both rows. Prompt caching reads cost 10% of the base input price on Claude Fable 5 but 5% on Claude Opus 5.6, while Batch API requests are 50% off. To fill in exact caching rates and batch discounts model by model, a developer turns to the full price list on Claude Platform, which is the Pricing page at https://platform.claude.com/docs/en/about-claude/pricing.